Coding errors on a prior authorization request are met with a request to clarify or fix them, not a denial, under the default rules of Anthropic's Prior Authorization Review Skill. If the ICD-10 diagnosis codes are invalid, the case goes to PENDING and diagnosis code clarification is requested. If the CPT/HCPCS procedure and service codes are invalid, the result is again PENDING, and the request is for code clarification or a corrected submission. Both rules sit in the Lenient Mode table of `references/rubric.md` in the anthropics/healthcare GitHub repository.